**Q: Enterprise admin here. Which switch enables claude.ai/design, and can I give it to only some people at first?**

Look under **Claude Design [standalone]** for the toggle labeled **Enable for your organization**, and switch it on. That activates standalone Claude Design, the version at claude.ai/design. It does not activate Claude Design in conversations and the Artifacts tab, which has its own setting.

Limiting the audience is possible on Enterprise plans through custom roles. Use the **Design** capability, found under **Artifacts**, to control who gets standalone Claude Design and to widen access in phases. Two cautions apply: the standalone version is closing, and granting broad access before a design system exists leads to functional but generic output.